A municipal transit agency's lost-and-found assistant runs on Claude Models on Google Cloud (Google managed). Its developer wants to see each model run inside a request and assumes this is possible, because the platform is marked stable for Claude's OpenTelemetry feature.

The stable label covers the feature as a whole, and model runs come from API tracing, which has a shorter platform list: the Claude API, Claude Platform on AWS, and Claude Models on Google Cloud (Anthropic managed). Four platforms are stable for OpenTelemetry yet absent from that list:

- Amazon Bedrock
- Amazon Bedrock (bedrock-runtime)
- Microsoft Foundry
- Claude Models on Google Cloud (Google managed)

On these four, SDK tracing is the option to look into. It is set up in code with the Anthropic SDK and has its own platform availability, which the developer should check before building on it.